Lucia teaches high school biology, and a student has asked her whether any working laboratory actually uses AI to study illness. She wants a named institution and an accurate account of what its people are attempting, without overstating the results.

The Garvan Institute of Medical Research in Sydney is one example. Anthropic features it in a piece called "How AI is being used in medical research," which says that scientists there are working with Claude toward two linked aims. They are trying to understand what causes disease, and to turn what they learn into new medicines. Lucia can give her student the institute, the city, and the AI involved, which is Claude. To stay accurate, she should present both aims as things the Garvan scientists are trying to do, since that is how Anthropic describes the work.